**Q: Which Claude Code version came with the Claude Desktop release from September 13, 2026?**

Version 2.1.270. Claude Desktop ships with its own bundled copy of the Claude Code CLI, and v1.52386.6, released on 2026-09-13, updated that copy to 2.1.270. The same release had no user-facing changes for Cowork or for third-party (3P) deployments. That number belongs to v1.52386.6 specifically, because later desktop releases bundled newer versions. For example, Claude Desktop v20.24353.0 (2027-01-05) bundled Claude Code 2.1.359.